**Communication samples: VSDK_CommandChannel, VSDK_CallIn and VSDK_Callout**

VSDK_CommandChannel, VSDK_CallIn and VSDK_Callout make up the Communication category of Zoom's official Video SDK samples for Windows, as grouped in the Zoom plugin for Claude's samples guide. VSDK_CommandChannel sends and receives custom commands, with the guide noting 60 messages per second. VSDK_CallIn covers PSTN dial-in, meaning phone dial-in support, and VSDK_Callout covers the opposite direction, PSTN phone dial-out.